**Is `status` a plain string and `setup_template_version` a number?**

*My parser for the Claude API's External Storage response treats `status` as a string and `setup_template_version` as an integer. Are those assumptions right?*

Neither matches the documented example for the beta Get External Storage endpoint, `GET /v1/organizations/external_storage/{external_storage_id}`. There, `status` is an object with a `type` field, and `setup_template_version` is a quoted string. These are the relevant fields from that example:

```json
{
  "setup_template_version": "2",
  "status": {
    "type": "pending_configuration"
  },
  "user_profile_id": "uprof_01SDCCSbTxrXDpWc1phhtcfK"
}
```

Read the state from `status.type`, shown here as `pending_configuration`, and handle the template version as text. The example also gives `user_profile_id` as the string `uprof_01SDCCSbTxrXDpWc1phhtcfK`.